# Decision guide: plugin skill or MCP skill in Claude Code

A publisher who ships both a Claude Code plugin and a Model Context Protocol (MCP) server has two places to put a skill. A *plugin skill* arrives with the installed plugin. An *MCP skill* is served by the MCP server that the user connects to. Four questions settle the choice.

**1. Does every user get identical content?** If so, put the skill in the plugin. Connecting to your server is not enough to receive it: those users need the plugin too.

**2. Does the content vary with the user's account on your service?** A skill that changes with the account's organization, role, or settings belongs on the MCP server.

**3. Does the skill rely on the `allowed-tools` field or on `!` commands?** Both work in a plugin skill, and neither is available in an MCP skill. Other features are also unsupported in MCP skills, so check the skill's needs before serving it.

**4. Can the server describe the skill's files?** A server that serves a skill should list every file in it along with that file's SHA-256 digest, as the MCP Skills extension describes.

| Situation | Home for the skill |
| :- | :- |
| Same for all users | Plugin |
| Depends on organization, role, or settings of the account | MCP server |
| Uses `allowed-tools` or `!` commands | Plugin |

Choose exactly one home per skill. A skill published in both places can appear twice. Suppose the plugin `my-plugin` has a `pdf` skill, and so does a server that users add under the name `docs`. Users and Claude can then see both `my-plugin:pdf` and `docs:pdf`.